**How to request higher rate limits on Claude Platform on AWS**

Organizations on Claude Platform on AWS ask Anthropic for higher limits, or for a higher usage tier, through a form in the Claude Console.

Before starting, check the IAM principal you sign in with. The **Request higher limits** feature passes through the AWS gateway, so the principal needs `aws-external-anthropic:ListAccountRateLimitIncreaseRequests` to see the button and `aws-external-anthropic:CreateAccountRateLimitIncreaseRequest` to submit. Lacking the first, you see **Contact sales** and no error. Lacking the second, an error appears when you send.

1. Sign in to the Claude Console with the Admin role.
2. Open `platform.claude.com/spending/rate-limits` and click **Request higher limits**.
3. Complete all the fields. Approximate numbers are acceptable.
   - **Which models?** takes the models that need more capacity.
   - **Peak tokens per minute** takes **Input** and **Output** peaks, not daily totals. The figures apply to each selected model. Exclude cache reads from **Input**, because for most models they don't count toward input-token limits.
   - **What are you building, and why do you need higher limits?** takes your use case and reason. Put any per-model differences here, along with a request for a higher tier or spend cap.
   - **Expected monthly spend** takes a whole number of US dollars.
   - **Contact email** takes a single address.
4. Click **Send request**.

Anthropic support reviews the submission and answers at the contact address. An organization may send one request every 24 hours, so collect the numbers for all affected models before submitting.